**Q: I thought calling init on the Zoom Cobrowse SDK begins the cobrowse session. I call it, it succeeds, and nothing is shared. What am I missing?**

Initialization and starting are separate steps. In the customer example from the zoom-cobrowse-sdk skill (partner-built Zoom plugin, `anthropics/knowledge-work-plugins`), `ZoomCobrowseSDK.init` takes a settings object and a callback receiving `success`, `session` and `error`. The page then fetches a customer JWT from the token server with `role: 1` and passes it to the session's `start` method as `sdkToken`. The example stores the session in `sessionRef` and starts it from a button click.

```javascript
ZoomCobrowseSDK.init(settings, function({ success, session, error }) {
  if (success) {
    sessionRef = session;
  } else {
    console.error("SDK init failed:", error);
  }
});

// After fetching the customer JWT
sessionRef.start({ sdkToken: token });
```